**Q: Half my inquiries are one-liners like "do you guys do repairs?" with no details. What does the speed-to-lead skill in Anthropic's Small Business plugin do with those?**

An inquiry without enough information to sort goes in the skill's Unclear bucket, and the action is to reply with one question. Claude is told to ask the single question that resolves the inquiry, meaning the one whose answer changes the outcome. The skill is explicit about the limit: "Not a form, not four questions." It lists the most common resolving questions as what service, where, and when. For a vague repair request, the reply might ask only where the job is, if location is what decides whether it fits.